A person who looks after a fund's investors has three long forms from prospective clients on his desk, a letter to draft and a meeting tomorrow he has not prepared for. He wonders what an AI system could lift from him without changing how investors experience the firm. In Anthropic's guide "The AI investment firm," the back-office investor relations seat gives Claude questionnaires, letters and meeting prep. Investor relationships and messaging stay with the team. The guide's principle is that Claude can take on routine work while people focus on decision-making and judgment. Under that split, Claude works on the forms, the letter and the meeting preparation, and he keeps the relationships and decides what the firm says.